Before a parent meeting, a school bursar named Gareth has the fees workbook open in Excel and a letter open in Word. He would like to know that Claude can see both before typing a long request. His habit so far has been to send a throwaway question as a test.

The sidebar already shows him. Once cross-app mode is enabled in the Claude add-ins for Microsoft 365 (the mode in which Claude reads from one app and edits another), connected-app indicators appear in the sidebar when other Excel, PowerPoint, Word, or Outlook sessions are linked. Gareth can look there in Claude for Word to confirm that the Excel session is connected. If Claude doesn't see an open file, he should check that the add-in is activated in that app and that "Let Claude work across files" is on in the add-in's Settings.